**Finding container and skill information in the Claude Messages API**

For requests involving the code execution tool, details about the container that the request used are described by one object in the Claude Messages API, named `Container`. A skill that was loaded inside a container has a type of its own on the response side. That response model is called `ContainerSkill`.